A 330-second limit applies while you wait for gateway pods to disappear during removal of one Helm install of a Claude Enterprise MCP tunnel. Should that time run out, don't retry straight away: `kubectl -n mcp-tunnel get pods` reveals whether a pod is stuck. The full stop sequence for an install named `mcp-tunnel` scales the deployment to zero, waits, and ends in `helm uninstall`:

```bash
kubectl -n mcp-tunnel scale deployment/mcp-tunnel --replicas=0
kubectl -n mcp-tunnel wait --for=delete pod --timeout=330s \
  -l app.kubernetes.io/instance=mcp-tunnel,app.kubernetes.io/component=gateway &&
  helm uninstall mcp-tunnel -n mcp-tunnel
```